Edit access to a classic claude.ai project is enough to get it tagged when its ID can't be obtained. The beta project tag endpoints on Claude Platform need a project ID, which for a classic project comes from the spend CSV export, the Claude Enterprise Analytics API, or the Compliance API. If those don't yield it, someone who can edit the project can add the tag in claude.ai.